**I ran the tool search notebook and the stock price changes wildly between runs. Isn't it pulling live market data?**

It isn't. The Claude Cookbook recipe "Tool search with embeddings" (November 24, 2025) executes discovered tools through a Python function, `mock_tool_execution(tool_name, tool_input)`, which exists only for demonstration. Each branch returns a JSON string:

- `get_stock_price` returns random figures, including a price between 100 and 500.
- `convert_currency` applies a random exchange rate between 0.8 and 1.2.
- `get_market_news` returns placeholder articles, five at most.
- `calculate_compound_interest` is the exception among the finance tools, since it computes its result from `principal`, `rate`, `years` and `frequency`.

A tool name that the function doesn't recognize gets a generic response containing `"status": "executed"`. In a real application, you would call actual APIs or services in place of these mocks.